**Checking and using processors in the Zoom Video SDK for Web**

Processor support in the Zoom Video SDK for Web is checked separately for video, audio and share, through the booleans returned by `isSupportVideoProcessor()`, `isSupportAudioProcessor()` and `isSupportShareProcessor()`. Creating a processor and adding it are distinct calls on the `Stream` media object. The `Processor` arrives in a promise from `createProcessor(params)`. Adding and removing it resolve only to an empty string, typed `Promise<"">`, from `addProcessor` and `removeProcessor`.

```typescript
if (stream.isSupportVideoProcessor()) {
  const processor = await stream.createProcessor(params);
  await stream.addProcessor(processor);
}
```